Marisela runs operations for a small online shop and has drafted a plan for a change to how orders are handled. On paper it works, but she has only pictured it on an ordinary day, and she wants to know how it holds up when everything goes wrong at once.

A plugin in the Claude marketplace on claude.com is built for that question. It is called "What If the Stress-Tester Built This", and it is made by Lex from SigmaStudioz. Its stated purpose is to "Run the worst day before trusting a plan", which means the plan is examined under its hardest conditions first and trusted only afterward. Marisela can open the plugin's listing in the marketplace and use its "Add to Claude" link, which opens in a new tab.